Zero data retention (ZDR) eligibility extends to letting Claude decide how much to think on each request, although restrictions apply to Covered Models. The same capability has stable status on Microsoft Foundry, on Claude Models on Google Cloud (Google managed as well as Anthropic managed), on Claude Platform on AWS, on Amazon Bedrock and its bedrock-runtime variant, and on the Claude API itself. Its name is adaptive thinking.